**Assigning a TestDino run case by email address**

A user who wants to hand a case in a TestDino manual test run to a colleague may know only that person's email address, such as alice@example.com. An email address is an accepted way to specify the assignee, and a user ID is the other. The TestDino plugin's `testdino-manual-runs` skill records that both forms are valid for the same field of the manual-run tools, `updates.assigneeUserId`.